The Anthropic SDK's environment variables decide whether it attempts a Workload Identity Federation exchange at all. With no active profile, it needs `ANTHROPIC_FEDERATION_RULE_ID`, `ANTHROPIC_ORGANIZATION_ID` and either `ANTHROPIC_IDENTITY_TOKEN` or `ANTHROPIC_IDENTITY_TOKEN_FILE`. If one is unset, it reports missing credentials, so set all three or configure a profile. `ANTHROPIC_API_KEY` and `ANTHROPIC_AUTH_TOKEN` win precedence: when either is set, the SDK authenticates with it and does not federate until you unset it.